**Claude quit partway through an answer and said something about an image. Team plan. Bug?**

That matches how Claude's automated image checks behave. When one of these checks flags an image in a response, Claude halts that response and tells you about it. The checks apply to Claude Opus 5.6 and Claude Sonnet 5.6 on individual and Team plans, so if you were using either model, your Team plan is covered. An image check can make a mistake, which means the stop doesn't always indicate that you did something wrong.